**How can I get a Claude Code subagent to work somewhere other than my main checkout?**

Set `isolation: worktree` in the subagent's frontmatter, and Claude Code runs the subagent in its own git worktree, a separate checkout of the repository:

```markdown
---
name: code-reviewer
description: Reviews code for quality and best practices
isolation: worktree
---
```

With this setting, the subagent's Bash and PowerShell commands fail with an error if their working directory resolves to your main checkout. An error of that kind means the isolation check caught the command.

Claude Code applies other checks to a subagent in a worktree as well, but there are things those checks miss, so don't treat the setting as a complete barrier.